**Calling the Claude API directly, which models can reason between tool calls?**

That capability is interleaved thinking. On the Claude API, these models have it available in both the Messages API and Managed Agents:

* **Claude Fable:** 5.2, 5.1 and 5
* **Claude Mythos:** 5.2, 5.1, 5 and Mythos Preview
* **Claude Opus:** 5.6, 5.5, 5, 4.8, 4.7 and 4.6
* **Claude Sonnet:** 5.6, 5.5, 5 and 4.6
* **Claude Haiku:** 5.5

Claude Opus 4.5 and Claude Haiku 4.5 have it in beta, through the Messages API only. They need the deprecated extended thinking and the header `interleaved-thinking-2025-05-14`, and neither is among the Managed Agents models for this feature.